Claude Opus 4.5 and Claude Haiku 4.5 both have available status for extended thinking through the Messages API on five platforms:

- Amazon Bedrock (bedrock-runtime)
- Claude Platform on AWS
- Claude Models on Google Cloud (Anthropic managed)
- Claude Models on Google Cloud (Google managed)
- Microsoft Foundry (hosted on Anthropic)

With extended thinking, a request sets `thinking.type` to `"enabled"` and supplies `budget_tokens`, the budget Claude reasons against before its answer. The feature is legacy; adaptive thinking is recommended for models that accept it.